**Is there a way to work on my QuickBooks books from inside Claude?**

Yes. The Claude marketplace lists a plugin called Intuit QuickBooks, at claude.com/marketplace/plugins/quickbooks-labs. Its listing opens with the line "Do your QuickBooks Online bookkeeping in Claude." The product it names is QuickBooks Online, so the bookkeeping you do through the plugin happens against a QuickBooks Online company while you stay in a Claude conversation. The listing goes on to describe tasks such as categorizing transactions, reconciling accounts, running financial reports and sending invoices, all carried out from Claude.